**The webhook's role in the claude-quickstarts Vercel demo**

The `session.status_run_started` webhook in the Vercel self-hosted sandbox demo of Anthropic's claude-quickstarts repository is only a wake-up signal. On each delivery the Vercel Function drains everything waiting in the self-hosted environment's work queue. As a result, a single delivery recovers any deliveries that were missed. If a work item is bad, the function logs it and skips it, so that item cannot wedge the rest of the queue.